**Why `get_alerts` wraps its list in an object**

A tool whose natural result is a list might be expected to declare a plain array as its output schema. The `get_alerts` tool in the TypeScript MCP SDK weather server example (SDK 2.0.0 or higher) instead uses the form `z.object({ alerts: z.array(...) })` and returns its data under the same key:

```typescript
return {
  content: [{ type: "text", text }],
  structuredContent: { alerts },
};
```

The wrapper exists for compatibility. Among Model Context Protocol (MCP) clients, those on protocol version 2025-11-25 or an older one take nothing but an object as the outermost level of an output schema.